**Capping transcript size for `-p` and Agent SDK sessions**

Claude Code saves each session continuously to a local transcript file as work proceeds. For a non-interactive `claude -p` session, or one driven by the Agent SDK from a TypeScript or Python app, you can restrain how big that file becomes. The control is an environment variable, and it is called `CLAUDE_CODE_TRANSCRIPT_LOCAL_GC`.